Sometimes a user wants one Claude Cowork task to begin without anything Claude remembers from earlier chats. In cloud sessions, memory normally flows both ways: chat memories inform the task, and details from the task return to chat. Opting out has to happen ahead of the first message, because the setting is locked in once the task begins. The control for this is the "Memory" toggle in the "+" menu, which is switched off for that single task.